**What you need for Claude to operate a desktop**

Letting Claude click and type in applications takes a desktop for it to work in, a browser it can drive, and a way for you to tell it what to do. The usual answers are a Docker container that runs the desktop environment, a browser instance under Claude's control, and a chat interface for your instructions. All of it stays completely isolated from your main system. Together these pieces form the typical setup for Claude's computer use feature.